An advisor keeps many households' paperwork in the same shared folders and the same inbox. Before asking an assistant to gather a newcomer's statements, she wants to know how much it will open and how much detail will end up in the documents it writes.

The prospect-intake skill in Anthropic's Claude for Financial Advisors plugin tells Claude that a prospect's files are confidential, whether they are found in connected tools or uploaded in the chat. Two limits follow. Claude is to read only the files confirmed as the prospect's, and it is to carry into the outputs only what those outputs need. The outputs are a plain-English prospect summary, a detailed handoff for the firm's analysts and a "what to expect" memo. When searching connected tools, the skill has Claude show what matched, such as file names and email subjects, before reading any of it.